**Q: My agent burns calls guessing what my tool accepts. Does the Claude Cookbook tool evaluation example suggest what to write in a tool description?**

Yes. The "Tool evaluation" recipe has agents critique the tools they use, and the feedback in its sample report (September 2025; the Python agent loop sets the model to `claude-sonnet-4-6`) recommended a clear description that covers the supported syntax, the libraries or functions available, and the tool's limitations. It also recommended including examples of supported operations. The stated aim was to avoid trial and error. The advice came from agents working with an example calculator tool that had no description, where they discovered only through errors that exponentiation needs `**` and that `round()` is unavailable.